A salaried programmer at a brokerage has an employment contract that gives her firm rights in what she creates, and she wonders how a contributor agreement deals with that. Section 4, "Legal Entitlement," of the Individual Contributor License Agreement (CLA) v2.2 for Anthropic's Claude for Financial Advisors project has the Contributor represent that they are legally entitled to grant the license. Where an employer has rights to intellectual property the Contributor creates, and that includes the Contributions, the Contributor represents one of three things: that they have received permission to make Contributions on behalf of that employer, that the employer has waived such rights for the Contributions to Anthropic, or that the employer has executed a separate Corporate CLA with Anthropic. Someone in her position would need one of the three to be true.